`ccr_agent_proxy_credential_created` (schema name `CcrAgentProxyCredentialCreated`) is the Compliance API activity recorded when a Claude Code agent proxy credential is created. Such a credential holds a secret that the proxy injects into requests to approved external services. The activity gives the new credential's `credential_id`, its kind in `credential_type` (for example "bearer", "basic", "github_app" or "mtls"), its `display_name`, and the `profile_id` of its agent proxy profile. An abridged entry from `GET /v1/compliance/activities`:

```json
{
  "type": "ccr_agent_proxy_credential_created",
  "credential_id": "apc_01HX...",
  "credential_type": "bearer",
  "display_name": "Example credential",
  "profile_id": "capp_01HX..."
}
```